**Is the MCP `extensions` capability a list of names?**

*I assumed I'd send an array of extension names in my Model Context Protocol capabilities. Is that right?*

It is a map, not an array. SEP-2133, the MCP extensions proposal created 2025-01-21, adds an `extensions` field to both client and server capabilities. Each key is an extension identifier in the form `{vendor-prefix}/{extension-name}`, and each value is a settings object for that extension. The extension itself defines the schema of its settings, and `{}` means there are no settings:

```json
"extensions": {
  "io.modelcontextprotocol/ui": {}
}
```

With settings, the value could be `{"mimeTypes": ["text/html;profile=mcp-app"]}`. This describes the design as accepted in the Final SEP; the current MCP specification governs anything changed since.